# Case study: a checkout button that does nothing

A team tests its storefront with `claude-opus-5-5` and the browser use tool, a client toolset whose calls run in the team's own browser automation. In one run, clicking "Place order" changes nothing on screen, and further screenshots show the same page.

Two optional members of the toolset address this situation. Both are disabled by default, and because the team's executor can supply the logs, the team turns them on:

```json
{
  "type": "browser_toolset_20260801",
  "configs": {
    "read_console": { "enabled": true },
    "read_network": { "enabled": true }
  }
}
```

**What each read returns.** Both members answer with text, one line per entry, covering what has accumulated since that tab was last read. A `read_console` line is a log, warning, or error entry. A `read_network` line gives the request's method, URL, status, MIME type, and timing. A script error in the button's handler would therefore surface in the console output, and a failed order request would surface in the network output, with no need for repeated screenshots.

**The empty first read.** A tester had opened the checkout tab by hand, and the automation attached afterward. The first `read_network` result comes back empty. That proves nothing about earlier traffic, since entries exist only from the moment of attachment. Once the button is clicked again, the next read lists the failing request and its status.

**The token in the URL.** That request's URL includes a session token in its query string. Console and network entries are controlled by the page and frequently carry such secrets. The team changes its executor to redact credential-like values that it doesn't want in Claude's context, and to truncate very long entries, before returning the text.